The provisioning script at a mobile game studio lists members and API keys without trouble. Its new step, which creates a machine identity for the studio's dialogue-generation server, isn't accepted, even though the script sends the same `sk-ant-admin...` key as before.

The cause is the credential type. In the Claude Platform Admin API, the service-account, federation-issuer, and federation-rule endpoints accept only an access token with the `org:admin` scope. A Console Admin API key doesn't work there, and neither does a personal key or a service account key, although other Admin API endpoints accept those credentials.

To fix the script, the developer sends an `org:admin` access token in the `authorization: Bearer` header. A user needs the admin role to obtain one. When the SDK reads credentials from the environment, set `ANTHROPIC_AUTH_TOKEN` and unset `ANTHROPIC_API_KEY`, because the SDK sends the API key when both are set.